`computer-use-2025-11-24` and `computer-use-2025-01-24` are the two beta headers for Claude's computer use tool, which controls a desktop through screenshots, mouse and keyboard. The first is required by Claude Opus 4.7, Opus 4.6, Opus 4.5 and Sonnet 4.6, which use the `computer_20251124` tool version. The second is required by Claude Haiku 4.5, which uses `computer_20250124`. The header goes on every request. In the Python SDK, use the beta namespace and pass it through `betas`:

```python
# Claude Opus 4.7, Opus 4.6, Opus 4.5, Sonnet 4.6
betas=["computer-use-2025-11-24"]

# Claude Haiku 4.5
betas=["computer-use-2025-01-24"]
```